An existing Claude API federation rule cannot be pointed at a different issuer by editing it. Such a rule connects an external OIDC identity to Anthropic, and fields like its name, description, match and target can be replaced, but the issuer reference stays fixed because `issuer_id` is immutable. The response from Update Federation Rule, a beta endpoint that takes an `org:admin` OAuth access token and rejects Admin API keys, still reports the issuer in two ways: by ID in `issuer_id` and by name in `issuer_name`.